Converting an OAuth token into something a Rust client for the Claude API can send takes two steps. The secret is wrapped first, and a `match` then handles both a token with a stated lifetime and a token without one. With `token` as the response from the `oauth2` crate, the last lines of the `async move || { ... }` closure given to the client builder's `credentials()` read:

```rust
let access_token = AccessToken::new(token.access_token().secret());
anyhow::Ok(match token.expires_in() {
    Some(lifetime) => access_token.expires_in(lifetime),
    None => access_token,
})
```

The wrapper type is `AccessToken`, which the beta Anthropic Rust SDK exposes in `anthropic::credentials`.